Removal from Anthropic's eligibility list doesn't cancel an end customer's eligibility for zero data retention (ZDR) on Claude Platform. End customers are your company's own customers, and what counts is whether they were eligible when you first served them with ZDR. If so, they remain eligible after they come off the list, unless Anthropic tells you otherwise. Claude Opus 5.6 adds a date: there, the customer must be eligible when first served with ZDR on or after February 1, 2027.